# Nobody can sign in to claude.ai after changing the IdP

Suppose a Claude Enterprise organization changes its identity provider (IdP) while migrating to Claude Desktop on a third-party provider (Claude Desktop on 3P), and afterward no one can get into claude.ai. Who sends the request matters: it should be written from an Owner's or Primary Owner's email address. The team that handles it is Anthropic Support.